An internal-tools developer at an architecture firm is building a governance dashboard. It must show who uses Claude, which settings apply where, and what work has been done, and he assumes each of those needs a separate integration.

Because the firm is a Claude Enterprise customer, the Compliance API spans all of it. Beyond the Activity Feed of organization events, for Claude Enterprise organizations it covers:

- the directory of users, roles, and groups across every linked organization;
- the effective settings in force for each organization;
- chats, files, and projects in claude.ai organizations;
- sessions in Cowork, Claude Code, Claude Science, Claude for Microsoft 365, the Claude add-ins for Google Docs, Google Sheets, and Google Slides, Claude in Chrome, Claude Tag, and the new projects experience.

He builds against endpoints under `/v1/compliance/*`. The directory, settings, content, and session endpoints require a Compliance Access Key carrying the relevant scope.